The cookbook "Latency optimization on the Claude API" is Anthropic's published reference on reducing latency, meaning the wait before an application built on the Claude API completes a task. It is hosted on the Claude Platform site at https://platform.claude.com/cookbook/latency-optimization-latency-optimization. Reading about a technique does not replace testing it. Every workload differs, so a change counts as a win only after the project's eval shows that quality held and a measurement shows that the wait fell on that workload.